**Pod spec for Agent Proxy secret references in Kubernetes**

The pod spec of Claude Code's self-hosted Agent Proxy connects the proxy to its secrets file and to the Secret values. Add these settings under your container's name and roll out the change. Keep `fsGroup` if the pod already sets it; otherwise use a group that only the proxy's user is in.

```yaml
spec:
  securityContext:
    fsGroup: <proxy-group-id>
  containers:
    - name: agent-proxy
      env:
        - name: SELF_HOSTED_AGENT_PROXY_SECRETS_FILE
          value: /etc/agent-proxy-config/secrets.yaml
      volumeMounts:
        - name: secrets-file
          mountPath: /etc/agent-proxy-config
          readOnly: true
        - name: secret-values
          mountPath: /etc/agent-proxy-secrets
          readOnly: true
  volumes:
    - name: secrets-file
      configMap:
        name: agent-proxy-secrets-file
    - name: secret-values
      projected:
        defaultMode: 0440
        sources:
          - secret:
              name: example-api-token
```

Each further Secret gets another item under `sources`.